**Turning on plain-text rendering from the Claude Code command line**

A screen reader user who wants to opt in to Claude Code's plain-text interface directly from the command line can do so by adding a flag to the `claude` command. With the mode on, the user can follow what Claude is doing without a terminal layout in the way. The flag that enables this screen reader mode is `--ax-screen-reader`, and the full command reads:

```
claude --ax-screen-reader
```